A ticket-resale marketplace moved its trace collector to a new address on Friday and left a `301` redirect at the old one. On Monday the team found no Claude API traces for the weekend, and correcting the address didn't bring them back.

The Claude API disables a telemetry destination, the OTLP endpoint configured to receive OpenTelemetry spans, in two cases: when the endpoint replies with a `3xx` redirect, and when every delivery has failed for 24 hours. The redirect triggered the first case, since the API doesn't follow redirects.

Spans produced while a destination is disabled are dropped. Enabling the destination later restarts export for new activity, but the dropped spans are never sent, so the weekend's gap is permanent. For a future move, the team should put the new URL in the destination's settings and avoid redirecting from the old one.